A sales operations manager had seen reps abandon several tools within weeks and wanted to know what keeps a non-technical seller using one. Travis Bryant, Head of US Mid-Market GTM at Anthropic, says the interface is what made Claude Cowork stick for him, and he lists three reasons. Prompts read like English sentences. Outputs land in formats he already works in, namely docs, web pages and Salesforce updates. And the human-in-the-loop pattern is built in, which he explains as "Claude proposes and I approve before anything ships." Bryant adds that sales is full of people who got into the job for the customer conversations, and he says Claude Cowork can give them back the hours to do that.